**Q: Is my streaming code broken? On Claude Sonnet 5.6 the thinking summary shows up late, after a long gap with nothing to display.**

That timing is expected on Claude Sonnet 5.6, which delivers each thinking summary only after the reasoning has ended. There is no summary text to show while the model is still reasoning, so an interface built around streamed summaries appears to sit idle.

You have two options. One is to show progress another way during the reasoning. The other is to replace the summaries with thinking titles, a feature that is in beta. If your requests go through LiteLLM or a client that waits for text, also make sure it doesn't time out while Claude thinks.